An architecture firm wants to stop staff from uploading certain bid documents to Claude before anything is saved. Its IT developer clicked the connection test repeatedly and never saw a request about an upload.

The fit is file checks, a beta part of Inference hooks, which are available only to Claude Enterprise organizations. When a member uploads a file that a file check covers, Anthropic sends the firm's AI security server a file frame, a request with `type` set to `"file"`. It arrives before the file is stored or reaches Claude, and one allow or deny verdict decides that upload.

The frame uses the same endpoint, headers, and signature as the other frames, so no new route is needed. Only organizations with **Check files** on receive file frames. **Test connection** doesn't send one, which explains his empty log. To see one, he needs the setting on and a covered upload.